A technology journalist is writing about how automation companies choose the models behind their products. She wants direct remarks from engineers about which qualities mattered to them.

The Claude customer case study on n8n offers two. They concern the AI Workflow Builder, n8n's chat tool in which Claude assembles workflows by calling tools that add, connect and configure nodes. JP van Oosten, Engineering Manager of n8n's AI team, said: "Tool calling is top-notch in Claude, as well as its coding capabilities. These are essential to our approach in the AI Workflow Builder."

Oleg Ivaniv, Lead Engineer on the AI Workflow Builder, addressed response speed and output: "Latency and quality were really good." Both are the engineers' own assessments. Neither quotation names a model version; the case study separately says that n8n's prompts became heavily tailored to Claude Sonnet 4.5.